Pipeline jobs, narrow-judgment specialists and readable procedures each have their own place in the Claude for Healthcare plugin. Jobs run via `/workflows` are stored in `workflows/`. Specialists for narrow judgments are in `agents/`, and the procedures Claude reads are in `skills/`. These three directories, alongside the `.mcp.json` file, make up `plugins/healthcare/` in the anthropics/healthcare GitHub repository.